An operations coordinator wants a simple count from the personnel system and another from the help-desk ticket system. Each time, she has to file a request with engineers. She asks whether staff like her can get such answers on their own.

Anthropic's case study "Speeding up new medicine discovery" describes this happening at Bristol Myers Squibb (BMS). Operations teams there were beginning to query HR software and IT service management systems with Claude, asking in plain language and without relying on engineering teams. The case study presents this as the company's exploration extending beyond the lab, alongside the research uses of Claude. The word "beginning" matters: at the time of writing, this was an early use among operations teams at BMS.